**Will npm and pip installs work in my setup script if I lock down the network?**

*I'm configuring a Claude Code cloud environment and was about to set network access to None, assuming that setup happens before the restriction matters.*

That assumption is mistaken, because package installs in a setup script need to reach their registries. With **None** network access, registry installs fail unless they use a network secret, a credential stored in the environment for a particular host.

The default **Limited** level, with **Allow package managers** checked, covers common package registries, including npm, PyPI, RubyGems, and crates.io. For ordinary npm and pip installs, keep that level and leave the option checked.